Caller, model definer, opaque string reference: files are sorted into these three classes ahead of editing when a project moves to a newer Claude model. Only then do the model IDs change, and typed SDK constants change with them, so `Model.CLAUDE_OPUS_4_8` can become `Model.CLAUDE_OPUS_5_5`. This classify-then-swap work applies in every language supported by the `claude-api` Agent Skill, and the command that performs it is `/claude-api migrate`.